**Two different 403s on memory store calls. How do I tell them apart?**

Code in my Claude Managed Agents `limited` cloud sandbox calls the Claude API for memory stores, and the errors don't all read alike.

**Answer:** In Claude Managed Agents (beta), memory store, memory and memory version requests from a `limited` sandbox have two 403 messages. When another organization owns the API key and the request fails for that reason, the message starts:

```
This credential's organization is not allowed from this sandbox or network.
```

Other requests of these kinds that make a change get a message starting:

```
Requests sent from a sandbox with restricted network access are not allowed to create, change or delete memory stores or memories.
```

Both are resolved by moving the call out of the sandbox.